**Unlogged calls and forwarding a status answer**

Yesterday's customer call might still be missing from the CRM, which means a status summary drawing on that record might not reflect it. The precaution is to check the record's last activity before sharing the summary further. This applies to the answers that Claude Tag, the @Claude added to a team channel, gives about a deal or account when a CRM is connected to the channel.